A screenplay-continuity checker started with single scripts and now loads whole seasons of a show, close to a million tokens per call. Early traces showed complete prompts, and the new ones arrive shortened.

The cause is the content limit in Claude's OpenTelemetry tracing. In Full content mode, which puts prompts and responses into spans (the steps of a trace), each span from the Claude API or the Anthropic SDK holds up to 0.75 MB of content by default. That covers a 200k-token context window of English text. A full 1M-token context window needs about 4 MB.

If the observability platform accepts larger payloads, raise or remove the limit to keep long prompts and responses whole. The SDK option is `traces.max_content_bytes` (the spelling varies by language). In the Claude Console, the destination's setting is **Maximum content size in MB**.